**How `incomplete_content` items are typed and treated**

`incomplete_content` items, which show the unfinished block of a paused response in Resumable Messages (Claude API, beta), take their type from the block type with `incomplete_` placed in front:

- `incomplete_text`
- `incomplete_thinking`
- `incomplete_connector_text`
- `incomplete_tool_use`
- `incomplete_server_tool_use`
- `incomplete_mcp_tool_use`

More types can be added later. The items are for information only. A client is free to ignore them when it resumes, and it must not send them back in `messages`.